**Q:** If a response gets cut off at `max_tokens` and I resume it, will a backup model still step in on a refusal? And does the backup continue mid-sentence?

**A:** No on both counts. These are the two rules for using Resumable Messages together with server-side fallback, the beta Claude Messages API feature that retries a refused request on another model.

First, no fallback runs on a request that resumes after `max_tokens` or after the server timeout. Your code should be ready to handle a refusal on such a request itself.

Second, when Resumable Messages is turned on and a fallback does run, the fallback model starts the interrupted text again and doesn't pick up where the first model stopped. The response's `fallback` block marks where one model handed over to the next.